**Q: Say the draft plan sells BND at a loss and buys AGG. How does the portfolio-rebalance-review skill in Claude for Financial Advisors handle the wash-sale risk?**

Claude flags the pairing for the advisor or tax preparer to confirm. The skill requires that flag for any proposed sale at a loss paired with a buy of a fund tracking the same or a substantially similar index, with BND → AGG as its example, and Claude must never call a pairing safe. Where the holdings data reports that a position reinvests dividends or capital gains, Claude checks that for any position to be sold at a loss, since an automatic reinvestment inside the 30-day window can make the sale a wash sale. Losses reported as already disallowed under the wash-sale rule are mentioned as well.